When bringing an existing commerce agent onto the `anthropics/commerce-agents` reference, the order of changes has reasons behind it. An eval suite measures every other change, so the evals row leads whenever it applies. The request row, being config and assembly code that shows up in the next turn's usage, follows early. The loop row (who owns the conversation) is the biggest, so it is left to the end. The user gets a table with one line per mapped row, already-matching rows marked, and is asked which to convert. That conversion table is Step 3 of the commerce-builder command `/review-commerce-agent`.